Structured outputs is a Claude API feature that makes Claude's response follow a JSON schema. The developer supplies that schema as part of the request, and the reply comes back as JSON that matches it. A schema for customer feedback, for instance, can ask for a category, a confidence score, tags and a sentiment, and application code can then act on those fields.